Every apply can end up held when a developer passes a custom config to `build_server` for the anthropics/commerce-agents merchant MCP server on Managed Agents and omits one setting. Approval on this path happens when the platform pauses on `apply_change`, and the server's `default_config` already accounts for that. Provenance and guardrail checks apply to each stage and apply regardless. The setting that a custom config must also carry is:

```python
require_host_approval=False
```